To receive a remote participant's video in the Windows Zoom Video SDK, subscribe through that participant's canvas. Calling `sdk->getVideoHelper()->startVideo()` or `stopVideo()` will not do it, since those calls switch your own camera on and off, and helpers in general act only on your own streams. The partner-built Zoom plugin's video-sdk skill, in Anthropic's knowledge-work-plugins repository, lists this confusion among its common mistakes under the heading "Using Helpers for Remote Users."

```cpp
remoteUser->GetVideoCanvas()->subscribeWithView(hwnd, ...);
```